Suppose a custom tool in Claude's Python Agent SDK must take a required string and an optional integer that is at least 0. Constraints like that count as complex validation, and the `tool()` decorator handles them through a JSON Schema dict given as `input_schema`, in place of the simple type mapping recommended for ordinary cases.

```python
from typing import Any
from claude_agent_sdk import tool

schema = {
    "type": "object",
    "properties": {
        "text": {"type": "string"},
        "count": {"type": "integer", "minimum": 0},
    },
    "required": ["text"],
}


@tool("echo", "Echo the text", schema)
async def echo(args: dict[str, Any]) -> dict[str, Any]:
    return {"content": [{"type": "text", "text": args["text"]}]}
```